Amara is evaluating a coding tool for her infrastructure team. She knows that the output of shell commands is written to files and then read back, and she asks whether a command running in the sandbox could swap such a file or point it somewhere else.

Claude Code 2.1.251 addressed this case. It changed how Bash command output files are created and read back when commands run in the sandbox. The stated purpose is that a sandboxed command cannot redirect or replace those files.

The change covers both ends of the process, creating the file and reading it back, and its scope is commands that run in the sandbox. For her evaluation, Amara can note 2.1.251 as the version that introduced it and confirm that the team's installs are that version or newer.